**Why Microsoft 365 is absent from the add-in's "Connectors" menu**

A user opens the "Connectors" menu in a Claude Office add-in deployed on a third-party platform and sees no Microsoft 365 entry, although the Enterprise Admin Console configured one for Claude Desktop. This is expected, since the add-ins pass over those entries. An admin may also worry that dropping the Microsoft 365 connector from the add-ins' `mcp_servers` will break it in Claude Desktop. It won't: Claude Desktop doesn't depend on that list and reads its own key, `managedMcpServers`.